A user opens Claude, looks for the organization's search project in the sidebar, and finds nothing. The plan is the first thing to confirm, since only Team and Enterprise include the feature. An Owner can then check whether it is turned on for the organization. Reloading the browser or logging out and in again is also worth trying. These steps address a missing "Ask Your Org" project, the entry point for enterprise search.